The cache hierarchy in Claude prompt caching runs `tools` → `system` → `messages`, with each level building on the ones before it. A change at one level invalidates that level and every level after it. Tool definitions sit first, so modifying a tool's name, description or parameters invalidates the entire cache: tools, system and messages.